Every few months Kwame, a cloud administrator, replaces a Google key file that someone once downloaded and pasted into the team's CI settings. A developer now wants another one so that Claude can run in a GitLab pipeline, and Kwame would rather not issue it.

He doesn't have to. Claude Code for GitLab CI/CD, a beta integration maintained by GitLab, can reach Google Cloud's Agent Platform with Workload Identity Federation. The job presents an OIDC token minted by GitLab and impersonates a service account, so no service account key needs to be stored anywhere.

Two precautions go with this setup. Kwame should write trust conditions that are specific to the repository, and he should use a least-privilege service account, one that carries only the Agent Platform roles the job requires. He creates a dedicated account for the developer's project on those terms.